**Q: Our services are split across Python, TypeScript, C# and Go. Can all four post-process tool output before Claude gets it?**

Not equally. The Claude SDK tool runner (beta) executes tools and returns their output to Claude in `tool_result` blocks. Modifying those results before they're sent serves two purposes: transforming the output, and attaching metadata such as `cache_control`, which enables prompt caching on tool results.

Python and TypeScript let you edit the `tool_result` block. Python gets it from `runner.generate_tool_call_response()` and TypeScript from `runner.generateToolResponse()`. C# and Go give you no hook for changing that block. Go offers a partial route, since a handler can set `cache_control` on the inner content blocks it returns.